The owner of an online pottery shop, Lucía, wrote out the steps for preparing her parcel manifests and saved them for Claude Code in `.claude/skills/ship/SKILL.md`. When she types `/ship`, something other than her instructions runs.

Her file is a skill, a folder of instructions invoked by name. A skill of one's own normally replaces a bundled skill (one included with Claude Code) of the same name, but this name is an exception. Where `/ship` is available, Claude Code doesn't load a skill or command of yours named `ship`, `ship-local`, or `steward`. The bundled `/ship` or `/steward` runs instead. Moving the text into a file in `.claude/commands/` under the same name wouldn't help, because the rule covers commands too.

The folder name becomes the command, so Lucía renames it:

```text
.claude/skills/parcel-manifest/SKILL.md   ->  /parcel-manifest
```